So that teammates can be given a plant's profile without its rates, Claude for Manufacturing keeps the two on separate pages. Rate values, along with each rate's state, the person who gave it and the date, go in the `## Plant rates` block on a page that remains private and displays nothing but states in its readable view; that page is `Plant rates: <company>`. The shareable part is the `## Plant context` block on `Plant setup: <company>`. A rate value placed in the setup file is rejected when `plant_setup.py` runs `render`.